**Q: When Claude Fable 5.1 outputs a whole file to change two lines, is my code at risk, or is it harmless?**

The main cost is tokens and time. Compared with Claude Fable 5, Claude Fable 5.1 is more likely to rewrite an entire text file where a targeted edit would do. The file you end up with is usually the same either way.

What differs is efficiency: a full rewrite uses more output tokens and takes longer. Two cases are exceptions, namely short files and changes that touch most of the file. For a two-line change in a long file, the rewrite is the more expensive route. An instruction in the system prompt or first user message asking for surgical edits makes Claude Fable 5.1 behave like Claude Fable 5 on small and medium changes.